# RBAC Groups in the Claude API: what the list endpoint returns

A Claude Enterprise organization can read its RBAC Groups through the Claude API with `GET /v1/organizations/rbac_groups`. This call, named List RBAC Groups, belongs to the beta organization endpoints and lists the groups in the Claude Enterprise tenant. The RBAC Groups API is available only to Claude Enterprise organizations.

The response body has three top-level fields. `data` is an array of `BetaRBACGroup` objects, one for each group on the current page of results. `has_more` is a boolean. `next_page` holds either a string or null. The groups themselves live in `data`, while the other two fields serve pagination.

An example 200 response contains a single group that looks like this:

```json
{
  "id": "rbac_group_012rppKaSVsmTo6NqRDXQXNF",
  "created_at": "2024-10-30T23:58:27.427722Z",
  "name": "Engineering",
  "role_ids": [
    "rbac_role_016J8xVtKpDq3Wy9ZmN2hR4s"
  ],
  "source_type": "direct",
  "type": "rbac_group",
  "updated_at": "2024-10-30T23:58:27.427722Z"
}
```

Seven fields appear on that object. The `id` is `rbac_group_012rppKaSVsmTo6NqRDXQXNF` and the `name` is `"Engineering"`. The `type` reads `"rbac_group"`, and `source_type` has the value `"direct"`. Two timestamps, `created_at` and `updated_at`, are written in the form `2024-10-30T23:58:27.427722Z`.

The seventh field, `role_ids`, connects the group to roles. It is an array of RBAC role IDs, and it stays an array in this example even though it holds just one entry, `rbac_role_016J8xVtKpDq3Wy9ZmN2hR4s`. Code that reads the roles of a group therefore iterates over `role_ids` and receives identifier strings.